Hana runs a volunteer community for bookkeepers and is drafting behavior rules for its forum. She came across the conduct document in anthropics/claude-for-financial-advisors, Anthropic's GitHub repository containing a Claude Cowork plugin for financial advisors, and liked its structure. Now she wants to trace where the text came from so she can read the original and compare the two.

The answer is at the end of the repository's `CODE_OF_CONDUCT.md`, under the heading Attribution: "This Code of Conduct is adapted from the Contributor Covenant, version 2.1." Hana therefore has both a name and a version number to look for. Because the file says "adapted," she should not assume it matches version 2.1 word for word. The repository's adaptation covers a commitment, expected behavior, unacceptable behavior, scope, reporting and enforcement before that closing attribution.